A staffing agency's résumé-formatting tool has grown into several workspaces, and one engineer is asked to tidy all of them from the command line. His everyday `ant` CLI login won't cover that, because a usual sign-in works in a single workspace. The job calls for a sign-in with the `org:admin` scope, which can make changes throughout the Claude Console organization.

Two things must be in place first. He needs the admin role in that organization, since a person without it can't sign in with this scope. He also needs the latest `ant` CLI, which he confirms by comparing `ant --version` with the newest release at https://github.com/anthropics/anthropic-cli/releases. Then, in a shell kept for administration and with `ANTHROPIC_API_KEY` unset, he signs in:

```bash
ant auth login --profile admin --admin
```